`ProspectorCompany` is the Common Room object type for net-new companies, and its records are drawn from Common Room's external data graph. `Organization` is the object type for accounts already in Common Room. Its records come from the Common Room workspace and carry a full profile along with signal history. The Prospector usage guide in the Common Room plugin, a partner-built plugin in anthropics/knowledge-work-plugins, sets out this difference in origin.